**Finding information in a Bedrock session object**

Code that reads a Managed Agents session on Amazon Bedrock can group the example object's top-level keys by topic. Timestamps are `created_at`, `updated_at` and `archived_at`. AWS identities are under `created_by` and `execution_identity`. Consumption appears in `usage` and `stats`. Descriptive keys include `id`, `type`, `title`, `status` and `metadata`, and the setup shows in `agent`, `environment_id`, `resources` and `working_directory`. The remaining keys are `budget`, `outcome_evaluations` and `resource_arn`. Together these make up the example 200 response of the Claude API's beta Archive Session endpoint.